**An unanswered call in a session that is always busy**

A client's handler is wired to fire on `session.status_idle` or on a webhook, and a tool call sits without a result. The cause can be that the agent is busy with something else, which keeps the status at `running` and may mean neither signal is ever sent. This is a known consequence of async tools in Claude Managed Agents (beta), the setting under which the agent doesn't stop for open calls. The fix is to hold an event stream open and respond to each call's own event.